**Comparison: dates in PostgreSQL, Snowflake, BigQuery and Redshift**

The sql-queries skill, part of the Data Analyst plugin in anthropics/knowledge-work-plugins, records how four SQL dialects express the same date operations.

| Task | PostgreSQL | Snowflake | BigQuery | Redshift |
|---|---|---|---|---|
| Current date/time | `CURRENT_DATE`, `CURRENT_TIMESTAMP`, `NOW()` | `CURRENT_DATE()`, `CURRENT_TIMESTAMP()`, `SYSDATE()` | `CURRENT_DATE()`, `CURRENT_TIMESTAMP()` | `CURRENT_DATE`, `GETDATE()`, `SYSDATE` |
| Add seven days | `date_column + INTERVAL '7 days'` | `DATEADD(day, 7, date_column)` | `DATE_ADD(date_column, INTERVAL 7 DAY)` | `DATEADD(day, 7, date_column)` |
| Truncate to month | `DATE_TRUNC('month', created_at)` | `DATE_TRUNC('month', created_at)` | `DATE_TRUNC(created_at, MONTH)` | `DATE_TRUNC('month', created_at)` |
| Day of week | `EXTRACT(DOW FROM created_at)` | `DAYOFWEEK(created_at)` | `EXTRACT(DAYOFWEEK FROM created_at)` | `DATE_PART('dow', created_at)` |

BigQuery departs from the others in argument order. When truncating, it takes the column first and an unquoted unit second, and `TIMESTAMP_TRUNC(created_at, HOUR)` follows the same pattern for timestamps. When measuring a gap, Snowflake and Redshift write `DATEDIFF(day, start_date, end_date)`, leading with the unit, while BigQuery leads with the end value and closes with the unit: `DATE_DIFF(end_date, start_date, DAY)` or `TIMESTAMP_DIFF(end_ts, start_ts, HOUR)`. BigQuery subtracts a month with `DATE_SUB(date_column, INTERVAL 1 MONTH)`.

Weekday numbers also differ. The skill marks Sunday as 0 for the PostgreSQL expression and as 1 for the BigQuery expression.

To turn a date into text, PostgreSQL and Snowflake share `TO_CHAR(created_at, 'YYYY-MM-DD')`. BigQuery places a percent-style pattern first, in `FORMAT_DATE('%Y-%m-%d', date_column)`, and offers `FORMAT_TIMESTAMP` for timestamp columns.